**Does your Sonnet 5.5 agent think at length before its first output?**

Two Sonnet 5.5 workloads on the Claude API behave differently at the start of a reply. One, such as a long written memo, begins with extended reasoning before any text appears. The other, such as a claims agent that always looks something up first, starts with a tool call and leaves nothing to skip. Only the first kind gets faster when up-front thinking is dropped, which is the job of the `between_tools` thinking type (valid at `high` effort or below).